**How Claude can still know the time zone**

A user of Claude Desktop on third-party platforms (3P) may opt out of sharing the time zone and see that Claude knows it anyway. Two situations explain this. During a task or a Code session that runs on the user's computer, the computer's clock reveals the time zone to Claude. Code sessions on an SSH host that began before the opt-out are also exempt. Outside that SSH case, the app withholds the time zone once **Location metadata** is off, a switch available from version 20.10192.0.